**Clicking through to a pull request over a remote connection**

Elif develops on a remote server through ssh and tmux. Claude Code showed her pull request in a badge at the bottom of the screen, but she could not click it, so she looked the request up in her browser each time.

Claude Code 2.1.217 (July 21, 2026) improved the footer PR badge links to be clickable hyperlinks even when terminal support can't be detected, as can happen over ssh or tmux. On that version or later, Elif can open the pull request from the footer.

Anyone who does not want this behavior can opt out by setting `FORCE_HYPERLINK=0`:

```bash
FORCE_HYPERLINK=0 claude
```